The version constraint `^0.61` on `anthropic-ai/sdk` keeps a PHP project on the 0.x releases of the Anthropic PHP SDK. It is needed on Amazon Bedrock for any model older than Claude 4.7:

```bash
composer require "anthropic-ai/sdk:^0.61"
```

From 1.0.0 onward the package sends API version `2026-10-21`. Bedrock accepts that version only for Claude 4.7 and later, which leaves earlier models depending on the pin.